The `cold-start-interview` skill of the `product-legal` plugin (Anthropic's anthropics/claude-for-legal repository) uses past launch reviews as seed documents. It tells Claude to take 10 past launch review docs, from the launch tracker or from Drive, and read all of them. From those documents Claude is to build a risk calibration table based on what actually blocked versus what shipped. The table is then shown to the user for confirmation.